**Announcing skills support from an MCP server**

A server that wants to serve Agent Skills over MCP takes on two methods, `skills/list` and `skills/get`, and is also required to declare the `resources` capability. It signals this commitment through SEP-2133 extension negotiation. Per SEP-2640, the Final Skills Extension created 2026-04-23, the server adds `io.modelcontextprotocol/skills` under `extensions` in its capabilities. A server offering no optional features sets the value to an empty object, while this one also enables `directoryRead` (support for `resources/directory/read`):

```json
{"capabilities": {"extensions": {"io.modelcontextprotocol/skills": {"directoryRead": true}}}}
```